Shirin, a localization developer, opened a new project in VS Code and declined to trust the folder out of caution. She then changed her mind and expected to reload the window. Later, the Persian strings in some command output looked scrambled.

Both relate to the Claude Code VS Code extension in release 2.1.329 (November 19, 2026). It added a line above the message box that appears after you decline the trust prompt. Choosing Review trust on that line brings the prompt back without reloading the window.

The release also changed command output to show hidden characters, and control sequences other than plain colors, as symbols. As a result, Persian, Khmer, Lao, Sinhala and Malayalam text can look broken or out of order there. Shirin should keep that display change in mind before she concludes from command output that a translation is damaged.